**SSH config aliases in `ssh_host`**

The `ssh_host` parameter of a Claude Desktop SSH link can hold an alias from `~/.ssh/config`, a short name defined by an entry in that file. Such a link works only for users whose own SSH config has that entry. SSH links are `claude://code/new` links that open the page for a new Claude Code session on a remote host, and they need Claude Desktop v2.110.0 or later. Before sharing a link that uses an alias, consider whether every recipient has it defined.